While reconciling two cost exports, an analyst at a meal-kit company finds that the same Claude spending is labelled with an identifier in one file and left empty in the other. He suspects a data bug.

Both exports are correct, and the rows belong to the default workspace, the built-in workspace of every Claude Platform organization. The Usage and Cost Analytics API reports its usage and cost under its `wrkspc_` ID. The legacy Usage and Cost API is the exception: its reports show `null` as the default workspace's `workspace_id`.

To match the files, the analyst treats the legacy `null` rows as the default workspace. He can confirm the ID in two other places. API responses carry it in the `anthropic-workspace-id` response header, and a Developer API key scoped to the default workspace carries it in its `scope` field.